On his second day at an insurance firm, a new developer named Callum finds that his company's rules for Claude Code don't seem to have loaded. Some requests also stall with no reply at all. He needs something specific to tell the network team.

Claude Code 2.1.261 added an "Organization policy" line to `/status` and to this command:

```bash
claude doctor
```

The line says why the organization's policy could not be loaded, such as a proxy not passing the endpoint through. Callum can forward that reason.

The same release improved handling when the API sends no response headers. The retry now waits up to `API_TIMEOUT_MS`, which is 10 minutes by default, instead of another 3 minutes, and the messages say what to change.